**Q: I assume the Research Desk server falls back to the code in the solutions folder if I leave a TODO empty. Is that how it works?**

No. In the Research Desk workshop (Anthropic's anthropics/cwc-workshops repository), the copies in `research-desk/solutions` are excluded from the app's build. They are reference material, not code the server runs. If you are stuck on one of the numbered `TODO(workshop-N)` stubs, the unfinished pieces the workshop leaves for you to write, you have two options. You can compare your stub with the matching file in the solutions folder, or you can copy that file over the one in the app. Solution files sit at the same paths they have in the app, which makes the match easy to find.